**For a throwaway test database, I'd like to run self-hosted Claude Managed Agents on Postgres with no encryption key. What does that cost me, and when won't it work?**

Set `store.allow_unencrypted_credentials` (`CMA_STORE__ALLOW_UNENCRYPTED_CREDENTIALS`) to `true`. It defaults to `false`. The server can then start without `store.credentials_encryption_key`, at the cost of storing credentials in the database as plain text.

Four situations still call for the key, even with the flag on:

- The database has had a key at any point.
- You run Docker Compose.
- You set `git.allowed_hostnames`.
- You store OAuth credentials without a secret manager.

On Kubernetes, the Secret holding your server's keys must still contain a `CMA_STORE__CREDENTIALS_ENCRYPTION_KEY` entry, though it can be empty.